Three code paths in a brewery's operations software want quicker text from the Claude API. Tasting notes use Claude Fable 5.2 through the Messages API, supplier letters use Claude Opus 5 through the Messages API, and an inventory agent uses Claude Opus 5.5 in Managed Agents. The developer asks which paths need an extra header.

All three can use fast mode, which raises output tokens per second up to 2.5x at premium pricing. Only the supplier letters need a header. The single required beta header is `fast-mode-2026-02-01`, listed for Messages API requests to Claude Opus 5, a research preview that also requires contacting the account manager for access.

No required header is listed for Managed Agents, nor for Claude Fable 5.2, Claude Mythos 5.2, Claude Opus 5.6 or Claude Opus 5.5. The tasting notes set `speed: "fast"` on the request, and the agent sets it on its model object.